**Scheduled tasks** is a Claude for Government setting located under Config > Product availability. It was added in release 2026.10.14.1 and is on by default. Turning it off stops scheduled tasks in both Cowork and Code, and that effect applies on Claude Desktop 2.110.0 or later.